**Prepaid billing account here. Where's the button in the Claude Console to join the Development Partner Program? I can't find it.**

You can't find it because it isn't there. For accounts on prepaid billing, the Claude Console doesn't currently offer an option to join the Development Partner Program, Anthropic's optional program for sharing Claude Code sessions to improve its services, including model training.

What the Console does support is leaving. If your organization already joined, it can opt out there. Be aware that the move is one-way: once you leave, you can't rejoin from the Claude Console. Data shared before leaving is retained for up to two years.